**Q: We demoed it to a customer under an NDA, so the invention screen in claude-for-legal can mark it clear and move on without telling anyone, correct?**

Not quite. The `/ip-legal:invention-intake` skill in the ip-legal plugin says that confidential customer demonstrations under NDA, internal use, beta releases to named parties under NDA and draft papers not yet submitted are usually not "public" for § 102 purposes, § 102 being the US provision behind the bar dates. It adds that this depends on the facts. When a disclosure went to a customer or another external party, even under NDA, the skill has Claude flag the specifics for the prosecution team to assess. Your demo may well screen ✓, but its details still get passed along.